Staging tests and live traffic at a veterinary appointment-reminder service all run through one Claude API key. The developer separates them by hand, tagging each call in a spreadsheet, and has considered opening a second company account just for testing.

Workspaces on Claude Platform solve this inside a single organization. A workspace is a compartment for API usage that can stand for a project, an environment or a team, while billing and administration stay centralized at the organization level.

An organization admin, the only role that can create workspaces, adds one for staging and one for production. Each of these additional workspaces can then be given its own members, service accounts, Developer API keys and resource limits. The test harness gets a key scoped to the staging workspace, and that key can access only the resources in staging.